Tomás, an IT administrator at a logistics firm, has been asked which of the links to outside tools and which add-on packages see real activity. His current answer comes from a survey that half the staff ignored.

Two organization analytics methods in the Anthropic Python SDK cover this, one for connectors and one for plugins.

```python
# client: an Anthropic Python SDK client
connectors = client.organization.analytics.connectors.list()
plugins = client.organization.analytics.plugins.list()
```

The connector method calls GET /v1/organizations/analytics/connectors and returns `SyncPageCursor[AnalyticsConnectorActivity]`. The plugin method calls GET /v1/organizations/analytics/plugins and returns `SyncPageCursor[AnalyticsPluginActivity]`. Both signatures are `list(**params)`, with no positional ID. Tomás needs to keep `analytics` in the accessor: `client.organization.plugins.list(**params)` is a different method that returns `Plugin` objects instead of activity records.